**Q: I'm giving Claude a Wolfram Alpha tool in Python. Do I need to parse JSON out of what Wolfram sends back?**

Not in the Claude Cookbook recipe "Using the Wolfram Alpha LLM API as a tool with Claude", published April 3, 2024. There, the Wolfram Alpha LLM API answered with one plain-text string, and on a successful request the recipe's Python function returns it unchanged:

```python
response = requests.get(url, timeout=30)
if response.status_code == 200:
    return response.text
```

The string is divided by labels. In the population example it began with "Query:", then "Input interpretation:", then "Result:", and continued with topic sections such as "Names:" and "Demographics:". The recipe extracts no fields. It hands the whole string to Claude (`claude-haiku-5-5` in the code, called through the Anthropic Python SDK) as the tool's result.